**Q: A friend links her bank to Claude, but I can't find that option. Who actually gets it?**

The feature she's using is Personal Finance, and it's in beta with limited availability. You need a Pro, Max, or Ultra plan, and it's offered only in the US. Free, Team, and Enterprise plans don't have it. On the eligible plans it works in Claude on the web, Claude Desktop, Claude for iOS, and Claude for Android. If you meet all of those conditions and still see nothing, that can be normal: Anthropic is rolling Personal Finance out gradually, so some eligible users might not have it yet. It's also worth hovering over More in the side menu, since the entry may be listed there.